The servers in Gustavo's data center can't make outbound connections unless he writes a firewall rule. A team wants Claude to work on code there, and he wants the shortest possible allow list.

In a Claude Desktop SSH remote session, the Claude Code engine runs on the host, so the host itself must reach the organization's inference endpoint. If an OTLP collector is configured, the host must reach that too. Gustavo may also see attempts toward Anthropic: unless telemetry is disabled, the engine on the host reports to the same Anthropic hosts as a local Code session does. He can leave those Anthropic hosts blocked, because blocking them doesn't affect the session. Access to `downloads.claude.ai` is a separate question that depends on the installer that devices use.